**I assumed each Claude request could carry only one tool, so I was planning a separate call per tool. Is that how it has to work?**

No. You can hand Claude several tools in the same conversation by placing all of their schemas together in the `tools` list. A schema is the definition that tells Claude about a tool, and the combined list tells Claude about every tool it can use during the conversation.

The Claude Academy course on Claude with Google Cloud's Vertex AI does this in Python. Inside its `run_conversation` function, it calls the course's `chat` function with three schemas at once:

```python
response = chat(messages, tools=[
    get_current_datetime_schema,
    add_duration_to_datetime_schema,
    set_reminder_schema
])
```

With that call, Claude knows about the current-time tool, the date-addition tool and the reminder tool.